A finance analyst depends on an interactive budget dashboard that Claude built for him, and his weekly tasks read from folders scattered across his hard drive. He is about to switch computers and planned to carry everything in a single zip file.

An export from Claude Desktop on third-party (3P) won't cover either item. Live artifacts, which are interactive pages such as his dashboard, don't move in an export. To move them, he asks his administrator to copy his data, which is possible on devices that get their configuration from MDM or the Enterprise Admin Console.

The export also leaves out other folders that projects, tasks, and scheduled tasks in the Claude tab use, beyond a qualifying project folder directly inside the **Projects** folder. He can copy those folders himself and choose them again on the new device, or have the administrator's copy include them.